Teachers using a school-timetable assistant sometimes paste in a whole term's constraints, which the app splits into 35 separate text blocks in one message. After those messages, the earlier conversation is often not served from cache, although nothing in it changed.

The app relies on automatic prompt caching, the Claude API's top-level `cache_control` field. Finding the previous cache entry involves a 20-block lookback window, so a single turn that appends more than 20 positions can leave the earlier entry out of reach. Turns like that call for explicit breakpoints, meaning `"cache_control": {"type": "ephemeral"}` markers on content blocks, within the request's 4 slots.

Positions are not always the same as blocks. Consecutive `tool_use` blocks collapse to one position, and a run of `tool_result` blocks also collapses to one, so a long unbroken series of tool calls adds far fewer positions than its block count suggests.